**What does /pipeline-review do?**

`/pipeline-review` is a skill in the Sales plugin for Claude Cowork, and its job is to analyze the health of your pipeline. It does three things: it puts your deals in priority order, it flags risks, and it gives you an action plan for the week. The skill comes already structured to score opportunities, and you can edit it in conversation so that it uses your own stage criteria, at-risk thresholds and review doc format. To get it, add the Sales plugin in Cowork. Where an admin manages plugins, the plugin may not be available to you yet.